**Q: If my claude-agent-sdk-typescript job is exempt from auto mode, can I pick a different permission mode for it?**

No. In the anthropics/claude-agent-sdk-typescript repository, a job listed in `EXEMPT_FROM_AUTO_MODE` must set no permission mode at all. The normal rule is that every workflow step running the Claude Code action passes `--permission-mode auto` in `claude_args`. A job that cannot meet that protection is added, with the reason, to the matching exemption table in `.github/scripts/check_workflow_hardening.py`, and `EXEMPT_FROM_AUTO_MODE` is the table for auto mode. Under the repository's CLAUDE.md, being listed there means leaving the permission mode unset, so substituting another mode is not allowed.